**Q: Someone told me Claude helped Prosper Global troubleshoot a health data system in Pakistan, but that it took weeks of back-and-forth. True?**

The timing is wrong. Prosper Global reported that Claude helped its team diagnose the problem in a single conversation. The issue was a complex failure in DHIS2, the health information system that Prosper Global supports for Pakistan's national TB program, across 7 provinces and more than 15,000 facilities. The longer timeframe belongs to the comparison: Nayid Orozco, the organization's AI Solutions and Delivery Manager, told Anthropic that this diagnosis would normally take a senior developer several days, if not weeks.